A `.partial.md` file in a math-proof `siege` run, named in the pattern `DIR/…_q{k}.partial.md`, exists for a query that `DIR/index.md` marks "partial". It holds the unfinished, unverified notes of an engine (the worker answering the query) that was cut off. The draft and refine briefs tell the judge to treat such notes as leads only, with nothing in them established. The line "=== END OF ANSWER … ===" that closes each finished answer file is bookkeeping and is not mathematics.